**Q: I need a mock for tests. What does success look like when the Claude API adds someone to an RBAC group? I figured it was an empty body.**

The body isn't empty. A successful Add RBAC Group Member call (`POST /v1/organizations/rbac_groups/{rbac_group_id}/members`) responds with HTTP 200 and an `RBACGroupMember` object describing the membership:

```json
{
  "created_at": "2024-10-30T23:58:27.427722Z",
  "email": "user@example.com",
  "rbac_group_id": "rbac_group_012rppKaSVsmTo6NqRDXQXNF",
  "type": "rbac_group_member",
  "user_id": "user_01WxYzAbCdEfGhJkMnPqRsTu"
}
```

In your mock, keep `type` fixed at `"rbac_group_member"` and make `created_at` an RFC 3339 timestamp of when the User was added to the group. The real endpoint is part of the RBAC Groups API, which only Claude Enterprise organizations can call.